Editors at an energy trade magazine use Claude to draft explainers on grid batteries. The drafts scatter the reasoning into terse bullets, so readers never see how one idea leads to the next.

A detailed prompt wrapped in `<avoid_excessive_markdown_and_bullet_points>` tags targets this. Its closing paragraphs ask for items worked into sentences, single out technical writing, and state the goal:

```text
Instead of listing items with bullets or numbers, incorporate them naturally into
sentences. This guidance applies especially to technical writing. Using prose instead of
excessive formatting will improve user satisfaction. NEVER output a series of overly
short bullet points.

Your goal is readable, flowing text that guides the reader naturally through ideas
rather than fragmenting information into isolated points.
```

Depending on the model, a prompt this strict can suppress structure the content needs. Claude Fable 5.1 already formats sparingly, and Claude Sonnet 5.6 follows formatting instructions very closely.